Claude Tag never pings @channel, @here, or @everyone in Slack. When people tag Claude in from Slack, those three broad pings are not something Claude sends. User groups are a separate case: asked to notify a group such as an on-call rotation, Claude mentions that group and Slack notifies its members, provided the workspace's Claude app has the Slack permission that group mentions need.